The Claude desktop app stores conversations on each person's own device. For Claude for Government tenants, this means that desktop chat history is unaffected when a routing rule moves someone from one organization to another. The person's active sessions end and their seat and role in the old organization are lost, but the conversations held on their device stay as they were.